**Glossary: the vocabulary of thinking in the Claude Messages API**

These terms apply to Claude models that support thinking, for example Claude Opus 5.6 (`claude-opus-5-6`).

**Token.** A word or part of a word, and the unit in which Claude writes. Since tokens come out one after another, a reply without thinking begins directly with the answer, before any idea has been tested or any mistake caught.

**Thinking.** The working room ahead of the answer. In it Claude restates the problem, tests approaches, checks results and discards paths that don't hold up.

**Adaptive thinking.** Thinking whose amount follows the request. A question with a one-fact answer gets little thinking or none, while a tricky bug gets a long stretch of it. The request setting is `thinking: {"type": "adaptive"}`.

**Interleaved thinking.** Thinking that happens after each tool result while Claude is using tools.

**Thinking block.** A content block of type `thinking`, placed ahead of the answer. Its text is a summary or nothing; raw thinking is never returned there. The text is hidden by default, so an ordinary response has this shape:

```json
{
  "content": [
    {
      "type": "thinking",
      "thinking": "",
      "signature": "EosnCkYICxIMMb3LzNrMu..."
    },
    {
      "type": "text",
      "text": "**Apply the 25% discount first, then the $15 coupon.** You'll pay **$81.00**. ..."
    }
  ]
}
```

The empty `thinking` string above is the expected default, and the answer sits in the `text` block that follows.

**Signature.** The `signature` field of a thinking block. It is an encrypted copy of the full thinking, and Claude can pick it up in a later turn of the conversation.